An internal admin page for a chain of climbing gyms has a dropdown meant to show the company's Claude workspaces. As a stopgap the developer hardcoded the IDs, because the service account can read its own workspace but cannot fetch the list.

The service account's IAM policy on Claude Platform on AWS is scoped to one workspace ARN. `GetWorkspace` works under that scope, whereas `ListWorkspaces` is an account-scoped action that a workspace ARN constraint silently filters out. Enumerating workspaces requires a separate `Allow` statement with `Resource: "*"`:

```json
{
  "Effect": "Allow",
  "Action": "aws-external-anthropic:ListWorkspaces",
  "Resource": "*"
}
```

This statement is added to the policy's `Statement` array next to the existing one. The inference actions, such as `CreateInference`, remain limited to the single workspace named in the original statement.